Noor writes the onboarding checklist for her team's new developers. One step installs the `commit-commands` plugin for Claude Code, and newcomers keep asking her how they can tell whether it took effect.

She can give them three checks. Inside a Claude Code terminal session, typing `/` shows a plugin's skills under its name, in the form `/<plugin>:<skill>`; for this plugin, `/commit-commands:commit` should appear. The **Installed** tab in `/plugin` lists the plugin together with its scope, which shows whether it went in at user, project, or local level. From the shell, outside a session, this command prints the same list:

```bash
claude plugin list
```

Its output has `Version`, `Scope`, and `Status` lines, which a new hire can paste to Noor when something looks wrong.